Overly aggressive redlines slow negotiations, so proposed contract edits should hold firm on critical points while staying commercially reasonable. They should also be exact wording that can be inserted as written instead of loose guidance about what to change. Both rules come from the Redline Generation Best Practices in `/review-contract`, the contract review skill in the Legal plugin of Anthropic's knowledge-work-plugins repository, where they appear under the labels "Be balanced" and "Be specific".